**When the deck is too long for the slot**

Trimming a presentation is easier when a data appendix can absorb the detail. A user holding a 14-slide first pass from Claude Cowork can ask in a follow-up prompt for ten slides with the argument preserved. The request can say which detail moves to the appendix, which slides merge and which stay untouched, and it should ask for the speaker notes to be updated accordingly. This fits how the initial Cowork deck is meant to be treated: as a draft that later prompts steer.